**Where the reviewable files of a claims sweep land**

Someone reviewing a Medicare/Medicaid fraud screening run will find three kinds of rendered files in its run directory, `$FRAUD_OUT_DIR`. Each provider has an HTML packet called `provider-packet-<npi>.html`, where `<npi>` is that provider's NPI identifier. The dashboard is `index.html`, and the referrals also appear as a spreadsheet, `referrals.xlsx`. These files come from the renderer scripts (`render-packet.js`, `render-dashboard.js`, `render-xlsx.js`) of the fraud-detection skill in Anthropic's anthropics/healthcare GitHub repository.